**How many people did PwC train on Claude Code at once, and how long did it take?**

PwC put 400 leaders and consultants through Claude Code training in a single session that ran for about an hour. According to Anthropic's customer Q&A with PwC partner Ussama Baggili, the session got those participants building apps in under an hour. Baggili framed the design problem as getting 400 people to "pace through a real training in about an hour and walk out energized." He said that, whether or not the results were perfect, people left positive and optimistic about Claude Code and why they needed it.